An employee asking Claude about scheduling data sees only their own information, while a manager is limited to manager-level data. That is how the Claude marketplace listing describes permissions for the early-access Planday integration. By the listing's account, each action follows the Planday user permissions already in place, so nothing appears in Claude that the same user could not normally reach within the Planday app.